Some output in Claude Code is collapsed by default: MCP calls shrink to a line like `Called slack 3 times`, and a message from another of your sessions appears only as a `Message from @<sender>` preview. The transcript viewer expands these lines, and `Ctrl+O` opens or closes it. The same view answers which model produced an assistant message and when, alongside detailed tool usage and execution. To learn which keys work in the viewer under fullscreen rendering, press `?` while it is open.